**Pointing Claude Code at your Google Cloud project**

Three values route Claude Code to Claude Models on Google Cloud (Anthropic managed): a switch set to `1`, your project ID, and your workspace ID. If only one shell or one CI job should use the provider, define them as environment variables there. Otherwise they belong in the `env` block of the user settings file, `~/.claude/settings.json`, with your own IDs substituted for the placeholders:

```json
{
  "env": {
    "CLAUDE_CODE_USE_ANTHROPIC_GOOGLE_CLOUD": "1",
    "ANTHROPIC_GOOGLE_CLOUD_PROJECT": "my-project-id",
    "ANTHROPIC_GOOGLE_CLOUD_WORKSPACE_ID": "wrkspc_01ABCDEFGHIJKLMN"
  }
}
```